A theatre's costume rental system relies on a Python program that finds the fields in hire agreements. Usually the developer just wants the fields. Occasionally, for an odd layout, she wants Claude to understand the intricate logic behind the program. Her instructions mention the file by name and nothing more.

In an Agent Skill, which bundles `SKILL.md` instructions with files and scripts for Claude, the wording should make clear whether a script is to be executed or read. The verb carries the signal:

```markdown
Run `analyze_form.py` to extract fields
See `analyze_form.py` for the field extraction algorithm
```

The first line asks for execution, the most common case and the preferred one for most utility scripts. The second asks Claude to read the file as reference, a treatment intended for complex logic. She uses "Run" in the everyday steps and "See" in the notes on odd layouts.